**Would a 300-character search be accepted by tool search?**

*I've been telling my team that everything under 500 characters is fine for the Claude API's built-in tool search.*

That holds for only one of the two variants. A BM25 query can run to 500 characters, so 300 fits. A regex pattern tops out at 200 characters, so the same length is too long for this variant:

```json
{
  "type": "tool_search_tool_regex_20251119",
  "name": "tool_search_tool_regex"
}
```

An oversized regex pattern doesn't fail the HTTP request. The API answers with status 200, and the `tool_search_tool_result` block contains a `tool_search_tool_result_error` whose `error_code` is `invalid_tool_input`. Tell your team two numbers: 200 characters for regex patterns and 500 characters for BM25 queries.